**`access` values and filesystem enforcement**

`access` on a `memory_store` resource accepts `read_write` or `read_only`, and Claude Managed Agents uses `read_write` when the field is omitted. The setting is enforced by the filesystem where the memory store (beta) is mounted in the session's sandbox. A `read_only` mount rejects writes. On a `read_write` mount, writes produce memory versions, the immutable records of each change, attributed to the session. On Amazon Bedrock, the agent reaches a store through service-run memory tools, not a mounted directory.